**CloudTrail event for a Claude Tag AWS role escalation**

The CloudTrail event is what to include when you escalate an AWS role connection problem in Claude Tag federated agent access to your Anthropic account team. When STS refuses to issue credentials for Claude's token, for instance, CloudTrail shows an `AssumeRoleWithWebIdentity` event for the role with an error code such as `InvalidIdentityToken` or `AccessDenied`. Send the event along with the organization name, channel, time with time zone, and Claude's error text, and never send a token itself.